Reading back through a trademark case, a contracts-and-disputes counsel at a beverage brand notices that an entry from last month gives the wrong hearing date. Her instinct is to open it and fix the typo. The `/matter-update` skill in Anthropic's litigation-legal plugin (GitHub repository anthropics/claude-for-legal) handles mistakes another way. It does not edit past entries in a matter's `history.md`, the file where it appends dated events. In the skill's words, "Corrections are new entries that reference and correct prior ones." So she runs `/matter-update` with the matter's slug, its identifier, and logs a fresh entry that names last month's entry and states the right date. The new entry goes at the top of the file, since the most recent comes first, and the original stays as it was written.